The platform lead for a customer-support chatbot on Amazon Bedrock has been told to get Enterprise Frontier Safeguards (EFS) set up. She assumes that step one is typing the AWS account ID into Anthropic's Verification Portal, which is how most cloud accounts are linked to an Anthropic organization.

For EFS or zero data retention (ZDR) on Amazon Bedrock, the link is started from AWS. Which path applies depends on the goal:

| Goal on Amazon Bedrock | How to begin |
| --- | --- |
| EFS | Follow the procedure for Enterprise Frontier Safeguards on Amazon Bedrock |
| ZDR for your end customers | Follow the separate procedure for setting up ZDR for end customers |
| ZDR for your company's own use | Ask your Anthropic account team how to start |

Her goal is EFS, so she begins in AWS with the first procedure.